Files API availability has two stated exclusions: Amazon Bedrock and Google Vertex AI. The Files API is the Claude feature that uploads a file so that Messages API requests can reference it by `file_id`, and neither of those cloud platforms offers it. Being out of beta does not change this, so TypeScript code built on `client.files` does not carry over to Claude on Bedrock or Vertex AI.